**Zoom's OpenAPI specifications compared with Zoom Rivet**

Developers can reach the Zoom API through code generated from Zoom's OpenAPI specifications or through Zoom Rivet, Zoom's official API client library. The partner-built Zoom plugin for Claude, in anthropics/knowledge-work-plugins, compares the two on six points in its OpenAPI reference.

| Aspect | OpenAPI specs | Zoom Rivet |
|---|---|---|
| Coverage | ~103 endpoints | Full API |
| Maintenance | Deprecated (2018) | Actively maintained |
| Type safety | Requires codegen | Built-in TypeScript |
| Auth handling | Manual | Automatic token management |
| Pagination | Manual | Built-in helpers |
| Rate limiting | Manual | Built-in retry logic |

The first three rows concern what each option offers from the start. By the plugin's account, Rivet spans the whole API, is kept up to date, and ships with TypeScript types. The specifications stop at roughly 103 endpoints and yield type safety only after codegen, meaning code generation from the specification file.

The last three rows concern work done around each request. With the specifications, authentication, paging through results and coping with rate limits are all left to the developer. Rivet handles tokens automatically, supplies pagination helpers and includes retry logic for rate limiting.

The figure of about 103 endpoints matches the Zoom API v2 specification. An older file also exists for the legacy Zoom API v1, and it offers less coverage: about 93 endpoints. That file is likewise Swagger 2.0 JSON, is likewise deprecated, and is held in the github.com/zoom/api-v1 repository.